**When `add_response` runs in a Claude async tool loop**

`add_response` is the helper that stores Claude's response in `messages` in Anthropic's Python loop for async tools on the Messages API. For a response with tool calls, it runs only once each call has a result. The loop may first hold a `wait` call, leaving it unanswered while background work continues, so storing comes after the hold:

```python
add_response(response.content)
add_results([*first_results, *late_results])
```

With this order, an error during the hold cannot leave a call unanswered in the history. `add_results` stores the matching `tool_result` blocks.